**Our tutoring app should still answer when Claude is busy. Can I detect that condition in Swift and do something friendlier than fail?**

Yes. The Claude for Foundation Models Swift package (beta, built for Apple's Foundation Models framework in the OS 27 betas) gives you one case to watch: `LanguageModelError.rateLimited`. It covers HTTP 429, which means you hit a rate limit, and also HTTP 529, which means the Claude API is overloaded.

Three responses are common. You can answer that turn with `SystemLanguageModel`, which is a small change because Apple's on-device model and Claude use the same `LanguageModelSession` API. You can put the request in a queue and send it later. Or you can show the student a retry control. Bear in mind that the on-device model is sized for lightweight tasks.